Marisol produces beats in her bedroom studio and keeps Claude open while she sketches song ideas. She wonders whether she can look for drum hits and synth loops from the same conversation, without leaving it to browse a sample library.

Splice, a catalog of royalty-free samples, has a listing on the Claude marketplace at claude.com/marketplace/plugins/splice. The listing sums up its purpose in one line: "Search Splice's sounds catalog, build stacks & more!" A stack is a set of complementary sounds.

To set it up, Marisol opens the listing and selects "Add to Claude", which opens in a new tab. The listing's summary covers both things she has in mind: searching the catalog for sounds and building stacks from them.